**Rephrased or longer answers can still pass a RAG evaluation**

A generated answer may use different words from the reference answer, or say more than it does, without being wrong. In the recorded run of the Claude Cookbook's Retrieval Augmented Generation (RAG) guide (July 2, 2024), one answer said "per request" where the reference said "per turn", and the Claude 3.5 Sonnet judge accepted it because the numerical limits were identical. The test was substance: no contradictions and no missing critical information. Answers meeting that test received `<is_correct>true</is_correct>` in the guide's end-to-end evaluation.